**Q: I'm new to this. In the Zoom plugin's high-volume meeting design, can I just save whatever the create-meeting API returns and treat that as the meeting's state?**

Not by itself. The Zoom plugin's reference "Distributed Meeting Creation and Event Processing with Fallbacks", kept in the GitHub repository anthropics/knowledge-work-plugins, lists this among its distributed state rules: "Meeting state is event-sourced or projection-based, not only request-response based." In plain terms, state is derived from the events that arrive about a meeting, and a projection is the stored view built from those events. The reference topology shows the path: webhook ingress verifies the signature, events go onto a queue (Kafka, SQS or Rabbit), and projection workers write to the meeting state store. REST meeting creation and updates belong to a separate command plane.